**Checks before submitting a /grant-reporting draft**

`/grant-reporting`, a Claude for Nonprofits skill used in Claude Cowork, leaves the user with a draft grant report that needs review before it goes to the funder. Confirm that the figures match your program and financial records. Wherever Claude left a placeholder, meaning a bracketed marker for something not found in your documents, add the missing figure or write the explanation yourself. If a result fell short or a budget line ran over, talk to your program officer before you submit.